Lena, a developer at a tutoring company, has been asked whether their signing setup with Claude supports embedded steps, and whether those steps can start from the enrollment form the company keeps as a template. She checks the tool list of the SignNow MCP server, which connects Claude to a SignNow account.

Six of its tools concern embedded workflows, and they come in two matching sets of three. The first set is:

```
create_embedded_invite
create_embedded_sending
create_embedded_editor
```

The second set repeats the same three operations for templates:

```
create_embedded_invite_from_template
create_embedded_sending_from_template
create_embedded_editor_from_template
```

So the invite, sending and editor operations each have a plain version and a `_from_template` version. For the enrollment form, Lena's answer is yes: the three template variants are the ones that apply.